**Wording a refusal from a file policy**

Whatever your file policy says when it rejects a call goes to Claude word for word, so a local directory named in the explanation is exposed too. Leave such paths out. URL policies and the `confirm` approval callable are treated identically in the beta SDK browser toolset for Python and TypeScript. Claude receives the text as an error result, and the run moves on rather than stopping. The exception that delivers this text is `ToolError`.